Two buttons sit at the top of an architecture firm's internal tool: "Ask a question" and "Produce the site report". The developer has the first one working and is hunting through the SDK for a second method to start the graded job.

The same method serves both. For Claude Managed Agents in the TypeScript SDK, `client.beta.sessions.events.send` delivers `user.message` and `user.define_outcome` events alike. Its first argument is the session ID, and its second is an object holding an `events` array. The event's `type` tells the two apart. A session's kickoff uses one of them, never both.

```typescript
// "Ask a question"
await client.beta.sessions.events.send(session.id, {
  events: [{ type: "user.message", content: [{ type: "text", text: "Summarize the survey notes" }] }],
});

// "Produce the site report" (in a different session)
await client.beta.sessions.events.send(reportSession.id, {
  events: [{
    type: "user.define_outcome",
    description: "Write the site report as report.md",
    rubric: { type: "text", content: "- No empty sections remain" },
  }],
});
```